**Remote Control changes in Claude Code 2.1.224**

Remote Control, through which web and mobile clients attach to a Claude Code session, received several changes in version 2.1.224. Attached clients now see compaction progress and the post-compaction boundary rather than a silent pause, and `/clear` resets propagate to them. A connection failure shows a persistent indicator with details and a reconnect shortcut instead of only an 8-second toast. When a fresh session is created after compaction or `/resume`, the stale server session is archived instead of staying listed as a dead one.